**INC-2014.md in the On-Call Kit repository**

`test-fixtures/corpus/threads/INC-2014.md` is a file in Anthropic's GitHub repository anthropics/oncall-kit, the reference implementation called On-Call Kit. Its heading reads "INC-2014 — 2026-05-16 (FICTIONAL — test fixture)", which marks the contents as invented sample data. The file is written as a chat thread about an incident: an `mq-stall` alert fires, and two participants, Dan Kovac and Priya Shah, discuss a frozen queue and resolve it by evicting one pull request and capping retries at 3. None of this records a real incident.